**Oracle fails, null passes: what each outcome means**

The oracle and the null baseline each point to a specific defect in a Claude API eval. The oracle is known-good input, such as the reference answers, and should pass; if it doesn't, the harness or the grader is broken. The null baseline is known-bad input, such as empty output, a constant answer or the majority class, and should fail; if it doesn't, the grader is too lenient.